**Trimmed my strict tools and Claude's schema compilation still fails**

*Only the important tools are strict now. Same `Schema is too complex for compilation.` message. Next move?*

You've done step one of the order that applies to Claude structured outputs, so two steps remain. Look at nesting next: deeply nested objects with optional fields compound the complexity, so flatten those structures wherever you can. If that isn't enough and you still have many strict tools (tools marked `strict: true`), consider dividing them among separate requests or subagents instead of sending them all at once.

Check your model as well. On Claude 5.5 and earlier models, there's one more thing to do, which is reducing the number of optional parameters in the schema.